Four kinds of request can be rejected over a bad web tool domain list in Claude Managed Agents: creating an agent, updating an agent, creating a session and updating a session. The two session requests are checked when they supply `tools`. An entry such as `example.com:443` in `allowed_domains` or `blocked_domains` breaks the rule that entries are plain hostnames, so a request carrying it fails. The response has status 400 and error type `invalid_request_error`.